**Q: Claude Code keeps failing to commit for me with `gpg: signing failed: No secret key`. My key is definitely there, and signing works in my own shell. What gives?**

Your key is fine; the command just can't see it. With Bash sandboxing on, Claude Code runs Claude's shell commands in a sandbox that limits what they can access, and the `~/.gnupg` folder is hidden from those commands by default. A GPG-signed commit made inside the sandbox can therefore fail with that message.

Make the commit outside the sandbox instead. One way is to run it yourself in your own terminal:

```bash
git commit
```

The other way applies if Claude offers an unsandboxed retry of the failed command: approve it, and the commit runs outside the sandbox.